**My lookup function finishes almost instantly. So wrapping it as a Claude tool won't affect response time, right?**

It will. The speed of your function is only part of the cost. On the Claude API, every tool call adds at least one extra round trip, however fast the operation is. For a client tool like yours, Claude first responds with a `tool_use` block, your code runs the function, and then you send another request carrying the `tool_result` so Claude can continue.

One extra round trip is the floor, and more calls in sequence mean more trips. For substantial work that cost is worth paying. On a lightweight task, though, the overhead can be larger than the work being done, and if latency would dominate a trivial response, tool use is the wrong fit.